Three columns is the most a per-category panel grid gets under the formula `n_cols = min(3, n_cats)`, where `n_cats` counts the categories. Rows follow by integer division rounded up: seven categories give three columns and three rows. The figure is sized `(5*n_cols, 4*n_rows)`, and both the x and y axes are shared across panels. Anthropic's Data Analyst plugin (anthropics/knowledge-work-plugins) gives this layout as the small-multiples pattern of its data-visualization skill.

```python
n_cols = min(3, n_cats)
n_rows = (n_cats + n_cols - 1) // n_cols
fig, axes = plt.subplots(n_rows, n_cols, figsize=(5*n_cols, 4*n_rows), sharex=True, sharey=True)
```